Priya is building an agent that reviews flagged payments stored in MongoDB Atlas. Her first plan is to install a database driver inside the agent's sandbox and paste the connection string into its configuration, and she wonders whether the agent needs either one.

It needs neither. In the Claude Cookbook's fraud review agent, built on Claude Managed Agents, database access happens through custom tools whose Python `pymongo` code runs in the host application's own process and never in the sandbox. The session pauses when the agent calls a tool; the host runs the matching handler and sends a JSON result back.

```python
HANDLERS = {
    "get_transaction": lambda inp: tool_get_transaction(coll, inp["transaction_id"]),
    "detect_fraud_ring": lambda inp: tool_detect_fraud_ring(coll, inp["account_id"]),
}
```

Here `coll` is a `pymongo` collection held by Priya's process. The agent sees tool names and results, and it never touches the database or the connection string.